A veterinary clinic posts pet-care videos, and the practice manager, Rahul, has filming time for only one more this month. He needs to choose a topic and hand the vet a brief that rests on evidence.

For that decision, the vidIQ plugin for Claude offers `vidiq-next-video-planner`. Its marketplace listing says it ranks original next-video opportunities for an authorized YouTube channel. The ranking draws on five inputs: channel fit, competitors, outliers, search demand, and trend timing. Its stated uses include topic selection and evidence-based briefs, the two things Rahul is after.

The clinic's channel needs to be authorized, because the planner is described for authorized channels. Since the opportunities come back ranked, Rahul has an order to work from when he fills his single filming slot.